# Two-step routing in a LlamaIndex multi-document agent

The Claude Cookbook notebook "Multi-document agents" (published March 2, 2024) builds retrieval-augmented generation (RAG) over five Wikipedia articles: Toronto, Seattle, Chicago, Boston and Houston. It is written in Python with LlamaIndex and sets Claude Opus 5.5 (`claude-opus-5-5`) as the LLM. Every city has its own `ReActAgent`, an agent that reasons about a question, calls a tool and reads the result before answering.

A question passes through two decisions. First, the top-level query engine chooses which city's agent should receive it. Second, that agent chooses between its two tools: `vector_tool`, described as useful for retrieving specific context, and `summary_tool`, described as useful for summarization questions.

The caller sees none of this branching in code. One call on the top-level engine starts both decisions, and the answer text ends up in `response.response`:

```python
query_engine = vector_index.as_query_engine(similarity_top_k=1, verbose=True)
response = query_engine.query("Who and when was Houston founded?")
print(response.response)
```

Here `vector_index` is a `VectorStoreIndex` built from one `IndexNode` per city, each linked to that city's agent.

The sample runs show how the second decision splits:

| Question | Agent | Tool |
|---|---|---|
| "Who and when was Houston founded?" | Houston | `vector_tool` |
| "Summarize about the sports teams in Boston" | Boston | `summary_tool` |
| "Give me a summary on all the positive aspects of Chicago" | Chicago | `summary_tool` |

The Houston question asks for a particular fact, and it went to the vector tool. The Boston and Chicago questions ask for an overview of a topic, and both went to the summary tool.